The destination rule for Claude's OpenTelemetry tracing is a protocol rule: any platform that accepts the OpenTelemetry Protocol (OTLP) can receive the traces. A trace is the full record of one request through a system, and the Claude API and the Anthropic SDK produce traces for Messages API requests, tool uses and Managed Agents sessions. Anthropic names 19 partner platforms, such as Datadog and Langfuse. Those partners belong to the set of valid destinations, but the set also includes every other platform that accepts OTLP.